A freelance translator on the Claude Pro plan pays for extra usage in busy weeks and keeps a handwritten tally of what she thinks she has spent so far this month. She can't tell which part came out of her subscription and which part was billed on top.

The tally is unnecessary. Usage credits, the pay-as-you-go usage that Pro, Max, and Ultra subscribers can switch to after reaching their plan's included limits, are tracked in Settings > Usage (claude.ai/settings/usage). The usage dashboard there shows consumption in real time and clearly distinguishes included plan usage limits from usage credit consumption. She can also monitor her month-to-date usage credit costs and review her usage history, which reveals past consumption patterns that help her plan future work.